After refining a feedback synthesis in Claude Cowork, you can keep your standards for future runs. It takes a few minutes of conversation, and there are two routes. You can ask Claude to turn what was done in the current task into a new skill. You can also ask it to edit an existing plugin skill, like the Product Management plugin's `/synthesize-research`, using your feedback, since plugin skills are meant to be customized.